Suppose only one team should be able to sign in to an LLM gateway from Claude Desktop with their work accounts. Registering the single sign-on application in Microsoft Entra ID doesn't accomplish that alone, because its default lets every member of the tenant sign in. The choice of who may sign in is made on the Entra side, through what Microsoft calls restricting an app to a set of users.